Ines, who runs a dog-grooming salon, wants to see exactly what gets written down about her writing style and in what layout. Anthropic's Small Business plugin stores that record in the shared file `voice-profile.md`, which supplies this template:

```
## Voice profile — <owner name>
Built:    <date>  ·  Sources: <n> sent emails, <other sources>
Updated:  <date> — <what changed>

Greeting:      <exact form>
Sign-off:      <exact form>
Sentences:     <short/medium/long>, average <n> words
Contractions:  <yes/no>
Exclamations:  <never | rare | frequent>
Ask timing:    <line number where the ask typically lands>
Calls it:      <what they call their own product or service>
Formality:     <description>

Characteristic phrases:
  <phrases they actually use, verbatim>

Never uses:
  <phrases absent from every sample>

Sample, verbatim:
  <one real short email of theirs, as a reference point>
```

The Built line records the date and sources, and the Updated line records what changed and when. Eight fields then describe her habits. The profile ends with phrases she really uses, phrases she never uses, and one short email of hers quoted word for word as a reference point.